**Finding the tokens from an attempt before a server-side fallback**

*A Claude API request fell back on the server. I want the first attempt's usage, including how much it thought. Is that folded into `output_tokens`?*

It isn't. Both `usage.output_tokens` and `usage.output_tokens_details.thinking_tokens` exclude attempts made before a server-side fallback. They also exclude two other kinds of model call: compaction summaries and advisor calls. All three are reported as entries in `usage.iterations`, so read that field for the first attempt's usage. The thinking part of your request can't be met there, though, because entries in `usage.iterations` have no thinking count of their own.